The ncr-writeup skill in Anthropic's Claude for Manufacturing plugin treats a nonconformance report (NCR) blocked on a missing requirement as a normal outcome, not a failed run. In its own description, blocking is the skill doing the one thing it exists to do: "refusing to record a nonconformance against nothing." What it hands back in that case is a specific, answerable question, in place of a document that would not survive an audit.